The product owner of a live tutoring app wants her agent's answers to come out more quickly and asks a developer whether a Terraform setting can do that, and what it costs.

The setting is `model.speed` in the `anthropic_beta_agent` resource of the Anthropic Terraform provider (public beta), which manages a Claude Managed Agents agent. Its values are `"standard"`, the default, and `"fast"`, which gives significantly faster output token generation at premium pricing. Not all models support `fast`, and invalid combinations are rejected at create time. The documentation's example uses the default:

```terraform
model = {
  id    = "claude-opus-5-5"
  speed = "standard"
}
```

One detail matters if she later wants to stop paying the premium. Removing `speed` from the configuration keeps the current value until the model `id` changes, so an agent set to `"fast"` stays that way. The developer switches it back by writing `speed = "standard"`.